**Finding the agent's custom tool calls in a Managed Agents session**

To learn which custom tool an agent called, and with what arguments, list the session's events in the Claude Managed Agents beta API and look for the type `agent.custom_tool_use`. The tool is identified by `name`, its parameters are in `input`, the processing timestamp is `processed_at`, and the event has its own `id`. The fields `evaluated_permission`, `evaluation` and `session_thread_id` may or may not be present. The `types[]` query parameter filters the list down to these events:

```
GET /v1/sessions/{session_id}/events?types[]=agent.custom_tool_use
```